**A colleague told me that in the setup interview for the claude-for-legal AI Governance plugin, the red lines deserve the most care. Is she right?**

She is, and the README for Anthropic's `ai-governance-legal` plugin says as much: "Use case triage is only as good as the registry." Triage, run with `/ai-governance-legal:use-case-triage`, classifies a proposed AI use case against your registry as approved, conditional or never, so the quality of that registry limits the quality of the result. The README's advice is to spend the setup interview, `/ai-governance-legal:cold-start-interview`, getting your use case red lines right, because "they drive everything."